# Decision guide: `./gradlew run` or the shadow JAR for a Kotlin MCP server?

The Kotlin weather server, written with the Model Context Protocol (MCP) Kotlin SDK, starts from a single line, `fun main() = runMcpServer()`, which calls the function that sets up the server. There are two ways to reach that entry point.

**While developing, run it through Gradle.** `./gradlew run` starts the server directly.

**For production use, build the shadow JAR.** The project applies the `com.gradleup.shadow` Gradle plugin. Build first, then start the resulting file:

```bash
./gradlew build
java -jar build/libs/weather-all.jar
```

**For Claude for Desktop, point the app at the JAR.** Here you do not start the server yourself. You tell the app how to launch it in `claude_desktop_config.json`, where the `mcpServers` key holds one named entry per server, each with a `command` and its `args`. The `java -jar` command line is split across those two fields, and the relative path gives way to an absolute one:

```json
{
  "mcpServers": {
    "weather": {
      "command": "java",
      "args": [
        "-jar",
        "/ABSOLUTE/PATH/TO/PARENT/FOLDER/weather/build/libs/weather-all.jar"
      ]
    }
  }
}
```

Claude for Desktop learns two things from this entry: an MCP server named "weather" exists, and running `java -jar` with that path launches it. The form above suits macOS and Linux. A Windows configuration writes the path as `"C:\\PATH\\TO\\PARENT\\FOLDER\\weather\\build\\libs\\weather-all.jar"`, with the backslashes escaped. Until one server or more is properly configured, the app keeps its MCP UI elements hidden.

Whichever way it is started, this server speaks MCP protocol version 2025-11-25. Clients that support that version can connect, and clients limited to 2026-07-28 cannot.